`resource_descriptor` appears on two activities in the Claude Compliance API feed (`GET /v1/compliance/activities`): `claude_chat_sync_source_created` and `claude_chat_sync_source_updated`. Both concern sync sources, which sync external content into Claude chats. The field holds a short, provider-specific identifier for the external resource, for example `owner/repo` for GitHub or a file ID for Google Drive. On the creation activity it identifies the resource that was connected, and on the update activity it identifies the resource after the update. The field is an optional string and can be null.